Rapid-fire retries in a courier company's security widget seemed harmless, since refused calls "don't count". Then a colleague's unrelated export against Anthropic's Compliance API began running short of requests.

The widget calls the Security posture endpoint, which has a lower limit of its own, keyed to the parent organization just like the shared limit of 600 requests per minute. A request passes the shared limit first and then counts against the endpoint's limit. So a request that the endpoint's own limit refuses has still used one request of the shared budget, which the colleague's export also depends on.

The widget should wait the seconds in `retry-after` before trying again. Its developer should also read the `anthropic-ratelimit-requests-*` headers on this endpoint with care: they describe the limit that refused the request, or otherwise the limit with fewer requests left.